**The subagent loop behind each Workflow subtask**

The subagent loop, the Python function `run_subagent` in Anthropic's orchestration mode example for the Claude API, handles one subtask from the `Workflow` tool. Orchestration mode is a session-level switch that makes the model fan work out to parallel agents by default. Each loop is a small nested agent with two tools, bash and `report_findings`, and it inherits the main loop's effort level:

```python
MODEL = "claude-opus-5-6"
EFFORT = "xhigh"

# arguments passed on every subagent request
output_config={"effort": EFFORT},
tools=[BASH_TOOL, REPORT_TOOL],
```

Effort is set at the top level of the request, so no beta header is needed.